**Which Slack tasks map to which capability**

Reading a colleague's profile, with its custom fields and status, falls under User Management. Producing a formatted document, sharing it or exporting its content as markdown falls under Canvas. Posting a message, pulling a channel's history or opening a thread belongs to Messaging, and locating files, people, messages or public and private channels belongs to Search. These four groups are what the Slack MCP server offers to agents through the Slack plugin in Anthropic's knowledge-work-plugins repository.